Built-in web tools (`web_search` and `web_fetch`) are one of two routes to the web for agents on self-hosted Claude Managed Agents. They work through the server's inference provider and fit agents that research a topic or read current documentation. The second route is an MCP server that the operator runs. That route is the one to take when search queries and URLs must stay under the operator's control.